**Why an allowed command may be checked or blocked in Claude Code 2.1.326**

A wildcard shell allow rule does not always let a command through in Claude Code 2.1.326. Some such rules, for example one naming no program or one beginning with `$HOME`, are ignored and the safety check makes the decision. Calls covered by a wildcard rule whose program is a Windows backslash path are judged and can be blocked, whereas exact rules stay allowed. Anthropic said in its changelog that it planned to restore rules starting with `.\`. Both changes were made to auto mode.